An engineering manager, Dana, is planning an afternoon in which her team works through Anthropic's agent-sdk-workshop repository. Two senior developers want to build their own idea instead of following a prepared exercise, and Dana needs to know what that choice asks of them.

The Freeform breakout is the workshop exercise that fits them, and its tradeoff is more freedom for more work. The other breakouts arrive with tools, prompt and mock data in place. In Freeform each developer has three jobs:

1. Pick the tool categories and sub-agents, meaning groups of tools such as `knowledge` and helper agents such as `verifier`.
2. Write a system prompt, the agent's instructions, from scratch.
3. Either copy mock data from another breakout or write their own.

Dana lists these three tasks on the agenda so that the two developers come prepared with a use case.